**How to set up a multi-tool metrics pull in Claude in Chrome**

These steps prepare Claude in Chrome to collect numbers from two analytics dashboards, using Amplitude and Mixpanel as the example.

1. **Install the extension.** Claude in Chrome is open to users on any paid plan.

2. **Log into each analytics tool in Chrome first.** Claude reaches dashboards and reports through your sessions, so sign in to both Amplitude and Mixpanel before you ask for anything.

3. **Drag the dashboard tabs into Claude's tab group.** A green banner appears to confirm that Claude can access all of them. From then on Claude reads across every tool simultaneously, and you do not switch tabs for it.

4. **Write a prompt that names the metrics and the tool each comes from.** You can also say how the output should look:

```text
Pull my weekly metrics from both my Amplitude and Mixpanel open tabs.

From Amplitude: weekly active users (WAU) for the past 4 weeks, new user
signups this week vs. last week, and Day 1, Day 7 and Day 30 retention
for the cohort from 30 days ago.

From Mixpanel: feature adoption rate for new dashboard (% of WAU who
used it), conversion rate through onboarding flow, and top 5 events by
volume this week.

Output: Format as a summary I can paste into our weekly product update.
```

5. **Grant persistent access if permission requests slow things down.** When Claude asks for permission on every dashboard page, open Settings → Permissions and enable "Always allow actions on this site" for Amplitude and Mixpanel. The setting is meant for trusted work tools, and it makes multi-page navigation significantly faster.